**Q: A path-scoped `Read` permission rule covers Grep and Glob too, right? So a hook would be redundant?**

Don't count on it. Claude Code applies `Read` rules to the `Grep` and `Glob` tools only on a best-effort basis. The Claude Cookbook scheduled repository reviewer (Claude Agent SDK, Python) therefore registers a PreToolUse hook, a callback that sees each matching tool call and can deny it. Its function `deny_reads_outside_repo(repo)` returns a callback that denies paths resolving outside the repository, so read confinement holds without depending on `Read`-rule coverage. The registration inside `ClaudeAgentOptions` matches all three tools:

```python
hooks={
    "PreToolUse": [
        HookMatcher(matcher="Read|Grep|Glob", hooks=[deny_reads_outside_repo(repo)])
    ]
},
```

`HookMatcher` is imported from `claude_agent_sdk`.